Nadia's Python backend already starts E2B sandboxes for other jobs. She wants the same code path to bring up a research agent and hand back an address that her web app can call.

The Claude Agent SDK research agent from the Claude Cookbook's "Hosting your agent" notebook runs on E2B without changes. She builds a template named `research-agent` from the example's `hosting/Dockerfile`, then starts it from Python:

```python
from e2b import Sandbox

sbx = Sandbox(template="research-agent")
sbx.commands.run("./hosting/entrypoint.sh serve", background=True)
url = sbx.get_host(8000)
```

The `serve` argument starts the agent's HTTP server, `background=True` runs it in the background, and `sbx.get_host(8000)` returns the URL for port 8000. To keep sessions (saved conversations that can be resumed), Nadia mounts something at `/data`.